**`Notification` hook (Claude Agent SDK)**

`Notification` is a Claude Agent SDK hook event whose callback receives system notifications from the agent, so you can forward them to external services such as Slack. Registration needs no matcher (the optional filter pattern). The callback returns an empty object, because `Notification` hooks don't modify agent behavior. This Python version prints the message where a forwarding call would go:

```python
from claude_agent_sdk import ClaudeAgentOptions, HookMatcher


async def notification_handler(input_data, tool_use_id, context):
    print(input_data.get("message", ""))
    return {}


options = ClaudeAgentOptions(
    hooks={
        "Notification": [HookMatcher(hooks=[notification_handler])],
    },
)
```